ThroughLine is an organization that curates and maintains a global directory of verified crisis helplines. Anthropic works with ThroughLine to supply the helplines that appear in Claude's crisis support resources. The resources shown to a user are selected based on that user's location, so that the support options are relevant and local. The directory can also be reached at claude.findahelpline.com.